Safety Case files for Enterprise Frontier Safeguards (EFS, in beta) are stored in your customer-owned bucket, inside a folder whose name is your Anthropic organization ID. Cases and responses follow these paths:

```
<organization ID>/review-cases/<id>.json
<organization ID>/review-responses/<case_id>.json
```

To respond to a case, your team needs permission to create files under `review-responses/`. Limit create access to that one folder.